A response from a private MCP server behind an MCP tunnel on Claude Platform (research preview) retraces the route its request took: to the proxy, through the cloudflared connector and Cloudflare's tunnel edge, and back to Anthropic's back end. On the way in, the back end reached the edge over outer mTLS, the edge used the connection cloudflared had opened earlier, and the proxy chose the server by hostname. That inbound flow, from Anthropic toward your network, is called the request direction.